**Q: Okay, this might be a silly question, but my users type really casual stuff like "remind me in a week." No dates, no times, nothing. How would Claude ever turn that into an actual reminder in my Claude API app?**

Claude does it by combining custom tools that you build and provide. The reminder project in Claude Academy's "Building with the Claude API" course uses three of them. One gets the current date time, so Claude knows precisely when "now" is. Another adds a duration to a date time, which handles the "in a week" arithmetic reliably. The third sets a reminder in your system.

Once all three exist, Claude can take a natural language request like "remind me in a week," use the tools together to calculate the exact time, and set the reminder.